An operations lead named Tunde has been asked to write a one-line rule for colleagues who want to hook their work tools up to Claude. He does not want to explain every case, only where people should look first.

The rule is to start with a remote connector, meaning a connection that Claude makes to a tool through the web. Most Claude connectors are remote. They are the default choice, and they work everywhere a person uses Claude: web, mobile, Cowork, Claude Desktop and Claude Code. Tunde can point colleagues to the connectors page or the Connectors Directory to browse and add them.

His rule needs one exception. When a tool runs on the person's own computer, needs OS-level access, or has no cloud version, the answer is a desktop extension, which works only in Claude Desktop and Claude Code.